"Anthropic cannot establish where an organization's data is stored, so nothing was deleted." A developer at a boat-charter business sees that line when his season-end script tries to remove a stale itinerary project. His plan is to schedule the same call every night until it goes through.

That schedule would never help. The message belongs to a Compliance API 503 whose `error.details.error_code` is `organization_data_location_unknown`. It comes from the project delete (`DELETE /v1/compliance/apps/projects/{project_id}`) and the file delete (`DELETE /v1/compliance/apps/chats/files/{claude_file_id}`) in the new projects experience. For this code, the `x-should-retry` header is always `false`, and repeating the request returns an identical response.

Take the item off the retry schedule and check whether an earlier call already deleted the project. If the content still has to go, contact your Anthropic representative and give them the `request-id` response header from the failed call.